**Which project action in Claude can't be undone?**

One action removes a classic Claude project for good, along with its chats, its files, and the instructions you set for how Claude responds inside it. That action is "Delete." None of those items can be brought back afterward, and neither can the project itself. Archiving differs on this point: an archived project can be made active again with "Unarchive," while a deleted one has no restore option.